# How ip-legal setup differs from one user to another

The cold-start-interview skill of the ip-legal plugin (Anthropic's claude-for-legal repository) branches on several conditions. The table compares what it tells Claude to do in each case.

| Condition | One case | The other case |
|---|---|---|
| Role in `## Who's using this` | Lawyer: privileged/work-product header in `## Outputs` | Non-lawyer: research-notes header |
| Practice setting from Part 0 | Solo or small firm: consult-based approval matrix | In-house, midsize or large: approver chain |
| Trademark practice | Yes: the optional Part 6 (Brand protection) applies | No: Part 6 is skipped |
| Concrete first task named during the interview | Yes: the capabilities offer is skipped | No: Claude offers a tailored list and suggests `/portfolio` first |
| Research tool connected | Yes: citations are verified against a current database | No: every citation is flagged as unverified |

The first two rows are exclusive. Claude writes one header and never both, and it does not blend the two kinds of approval matrix.

When Part 6 runs, it records watched marks (or "none — reactive only"), watch jurisdictions (US, EU, UK, or global via a watch service), the watch service (Corsearch, CompuMark, internal review of new trademark filings, or none) and a weekly, monthly, quarterly or on-demand cadence in `## Brand protection`.

The capabilities offer is meant to answer two gaps together: not knowing where to begin and not knowing what the plugin can do. The skill calls `/portfolio` the fastest read on whether the plugin's register matches the real one.

The skill advises connecting a research tool before the first clearance. Cowork users do this in Settings → Connectors; Claude Code users authorize it when a skill prompts them.